**`user_message_uuid` after a mid-turn change**

`user_message_uuid` in the TypeScript Agent SDK names the `uuid` of the message a Claude Code turn is answering, and that message can change while the turn runs. A turn opened by an `isSynthetic: true` message, for instance, switches to a regular message that Claude Code picks up between tool calls. On Agent SDK v0.3.265 or later, the first reply after such a change carries the field as well. Earlier versions set it on just one reply frame per turn.